Claude Tag's admin settings keep Claude out of unapproved Slack channels and tools, but they cannot prevent a person from typing protected health information (PHI) somewhere Claude can read it. A healthcare organization using Claude Tag, the Claude app that works in Slack channels, should train everyone in the workspace that patient information never belongs in a public channel, in a channel Claude has been added to, or in a tool Claude is connected to. It should also run its data loss prevention tooling on the approved channels to catch mistakes.